**Q: What does ZPA mean in Zoom's device endpoints, and what can those calls do?**

ZPA stands for Zoom Phone Appliance. The Zoom plugin's Meetings reference in anthropics/knowledge-work-plugins lists five ZPA endpoints under the Devices tag of the Zoom Meetings API:

```
POST   /devices/zpa/assignment
GET    /devices/zpa/settings
POST   /devices/zpa/upgrade
DELETE /devices/zpa/vendors/{vendor}/mac_addresses/{macAddress}
GET    /devices/zpa/zdm_groups/{zdmGroupId}/versions
```

The `assignment` call assigns a device to a user or common area. The `settings` call gets ZPA settings by user ID, and `upgrade` upgrades ZPA firmware or the app. The DELETE request removes a ZPA device identified by vendor and MAC address. The last call takes a `zdmGroupId` and returns ZPA version info.